Fallback, under the Resumable Messages beta of the Claude API (header `resumption-2026-10-08`), is the handover of a refused turn to another model. It becomes relevant when a response has the stop reason `refusal` and no `available` token. At that point `stop_details.resumption` can carry the type `available_on_other_model`, which appears at a refusal. The application must not run the tool calls in the refused response. Because new resumption types can be added, code should treat only `available` as the signal for an ordinary resume and handle the refusal path separately.